**Access and the first troubleshooting step for self-hosted Claude Managed Agents**

Self-hosted Claude Managed Agents is available on request, and the request goes through your Anthropic account team. Members of a Claude Console organization that already has access can sign in to the Claude Console and switch to that organization. Troubleshooting a deployment begins with confirming that it runs the latest release. One exception applies: skip that check when an upgrade or a rollback is partway through.